**Sonnet 5 as the default classifier model for external sessions**

Sonnet 5 became a default in one specific role with the release of Claude Code 2.1.210. The default covers external sessions, where it is checked on the first request that a session makes and held fixed until the session ends. The component that received this default is the permission classifier of auto mode, one of Claude Code's permission modes, and the changelog lists the change as an improvement to auto mode.